**Worked Example: Reviewing a Claude Code Plugin's Structure**

Suppose a reviewer is given a growing Claude Code plugin, a package of components such as commands, agents and scripts. She checks it against the best practices in `component-patterns.md`, a reference belonging to the plugin-structure skill of the plugin-dev plugin in the GitHub repository anthropics/claude-plugins-official.

She starts with file names. One agent that writes documentation has a short, abbreviated name that says little about its job. The reference asks for full words instead of abbreviations, for descriptive names that indicate what a component does, and for file names that consistently match the component's purpose. She proposes `documentation-writer.md`, which satisfies all three.

Next she turns to maintainability. Some scripts are grouped by purpose and others by programming language, so she flags the mix, because the reference recommends using the same structure throughout. Several scripts sit many directories deep, and she suggests moving them up, since nesting should be minimized to keep directory depth manageable. She also asks the author to follow community standards, which the reference lists as "Use conventions."

Her last pass covers scalability. The author expects to add more components and would prefer to tidy up later. The reviewer points to two recommendations: plan for growth by choosing a structure that scales, and refactor early, reorganizing "before it becomes painful." She then opens the README and finds no description of the layout. The third scalability practice is to document the structure by explaining the organization in the README, so she requests that addition before approving the changes.